**Q: Hi! First week on our Zoom partner integration, and I've been handed the quoting feature. Which calls create quotes and read them back?**

Look at the Quote tag of the Zoom Commerce API. The partner-built Zoom plugin in anthropics/knowledge-work-plugins lists these in its Commerce reference:

```
POST /commerce/quote
POST /commerce/quote/preview
GET  /commerce/quotes
GET  /commerce/quotes/{quoteReferenceId}
```

In that order, `createQuote` creates a subscription quote for a Zoom Partner, `createQuotePreview` previews delta quote metrics and subscriptions in a quote, `getAllQuotes` gets all quotes for a Zoom partner, and `getQuoteDetails` gets quote details by quote reference ID. The tag has 6 operations in total; the remaining two are PATCH calls for updating a quote and submitting it for provisioning.